A server with an internal address in a private range like `10.0.0.0/8` isn't admitted by listing that range. What matters is the address its traffic uses when leaving your network, since that public address is the one Anthropic checks. This is the public-addresses-only rule of the IP allowlist, the beta setting that Claude Platform and Claude Enterprise organizations use to accept covered requests from trusted ranges alone.